A frontend developer is restyling the travel demo's cards and prefers each process in its own terminal, so she can restart one web app without touching the rest. She is working in Anthropic's anthropics/commerce-agents repository, on the ACME Travel example.

The pieces can be started by hand instead of through `scripts/run_demo.py`. First comes `npm ci` inside `examples/`, which installs the npm workspace holding the shared web package and the web apps. After that, three commands start the three processes:

```bash
uvicorn travel.api.main:app --app-dir examples --reload --port 8001
(cd examples/travel/storefront-web && npm run dev)     # :3001
(cd examples/travel/merchant-web && npm run dev)       # :3101
```

The first runs the API on port 8001. The second serves the traveler's storefront on port 3001, and the third serves the merchant portal on port 3101. She can run each line in a separate terminal.